**I just installed Anthropic's Customer Support plugin from the knowledge-work-plugins repo. Do I have a bunch of setup ahead of me before it does anything useful?**

No. The Customer Support plugin works out of the box with the MCP connections it includes, such as Slack for chat, Intercom as the support platform and HubSpot as the CRM. Connecting more data sources is optional and is how you get the richest experience from the plugin. Those additional sources are added through your Claude settings. A reasonable path is to start with the bundled connections, then add your team's own systems in Claude settings when you want the plugin to draw on more of your data.